**Q: I ran `/memo` in the Claude for Law School Clinics plugin and the analysis and conclusion came back empty. I'm guessing that's deliberate and not a bug?**

You guessed right. The memo skill in Claude for Law School Clinics (in Anthropic's claude-for-legal repository) builds a scaffold, and it uses three markers for the parts left to you. `[STUDENT ANALYSIS: ...]` marks where the application is blank by design, to be filled with your own reasoning. `[STUDENT CONCLUSION: ...]` marks a conclusion that is also blank by design. The third, `[RESEARCH NEEDED: ...]`, appears where a rule statement is a research gap rather than a conclusion. For that one, you run `/research-start` and fill in the rule.